Deciding where an install step belongs in Claude Code depends on what it prepares. If the step is project setup that your laptop and cloud sessions both need, like `npm install`, put it in a SessionStart hook. If it supplies the cloud VM with a toolchain or command-line tool missing from the pre-installed set, it belongs in the cloud environment's setup script.